**Worked example: a Python capability map for Claude's server-side tools**

A library that calls Claude on several platforms can refuse an unsupported tool before sending the request. This plain Python map records which server-side tools are generally available on each target. Its keys and labels belong to the application and are not API values.

```python
ALL = {"web search", "web fetch", "code execution", "tool search"}
TOOLS = {
    "claude_api": ALL,
    "claude_platform_on_aws": ALL,
    "bedrock": {"tool search"},
    "vertex": {"web search", "tool search"},
    "foundry_hosted_on_anthropic": ALL,
    "foundry_hosted_on_azure": {"web search", "web fetch", "tool search"},
}

def supported(platform, tool):
    return tool in TOOLS[platform]
```

Microsoft Foundry needs two entries because code execution works only on Hosted on Anthropic deployments and returns a 400 on Hosted on Azure. Agent Skills in the Messages API, programmatic tool calling and the Files API follow the code execution pattern exactly: they are present on the Claude API, Claude Platform on AWS and Foundry Hosted on Anthropic, and absent from Amazon Bedrock and Google Cloud Vertex AI.

A true result can still hide a condition. Vertex AI accepts only the basic `web_search_20250305`, without the `_20260209` dynamic filtering. Foundry Hosted on Azure is limited to `web_search_20250305` and to the basic `web_fetch_20250910`. Bedrock has neither web tool, and Vertex AI has no web fetch. Tool search is on all five platforms, yet on Bedrock's `bedrock-runtime` endpoint it works through the InvokeModel API and not through Converse.

If the map later grows to cover fine-grained tool streaming, that feature is generally available on all five platforms. The Bedrock entry deserves a comment: the docs list `eager_input_streaming` for all models, but older deployments (Opus 4.5/4.6, Sonnet 4.0/4.5, Haiku 4.5) have returned a 400 on that field.